A telecom administrator at a shipping company has two chores on her list. She must review and change a dial-in setup that belongs to the whole Zoom account, and she must set the worldwide dial-in link for one colleague.

Both belong to the TSP tag of the Zoom Meetings API, which has eight operations in the Meetings reference of the Zoom plugin for Claude. Account-level TSP information lives at `/tsp`, and the dial-in link has its own per-user path:

```
GET   /tsp                          tsp
PATCH /tsp                          tspUpdate
PATCH /users/{userId}/tsp/settings  tspUrlUpdate
```

GET on `/tsp` gets the account's TSP information and PATCH updates it. The third request sets the global dial-in URL for a TSP user. The names on the right are operation IDs, and the base URL is `https://api.zoom.us/v2`.